To keep a greenhouse-monitoring assistant consistent, its developer runs a script on her laptop that tags each definition file with a type and pastes one resource's identifier into another file. She wants this to happen in the automated build instead.

The Anthropic CLI command `ant apply`, which keeps Claude Platform resources as version-controlled files, covers both chores. It infers the kind of each file, and files can refer to one another by path. Its workflow also involves a file named `claude-lock.json`.

The command takes six flags: `--dry-run`, `--yes`, `--force`, `--prune`, `--upgrade` and `--lock-file`. A flag follows the command:

```bash
ant apply --dry-run
```

A CI (continuous integration) setup exists for `ant apply`, which matches her goal of moving the step off the laptop.